**Worked Example: Reviewing a Manual Accrual**

This hypothetical case applies guidance from `journal-entry-prep`, a skill in Anthropic's Finance & Accounting plugin. A preparer submits a manual accrual of exactly $120,000 for services received but not yet invoiced, billed in a foreign currency. The memo says only "accrual."

**Approver.** The skill's typical matrix sends non-recurring or manual entries under $50K to the accounting manager, those of $50K to $250K to the controller, and those over $250K to the CFO or VP Finance. At $120,000, this entry goes to the controller. An organization's actual thresholds may differ, because the skill says to set them by materiality and risk tolerance.

**Amount.** The controller questions the figure, since the skill flags suspiciously round amounts that may not reflect actual calculations. Because the entry involves a foreign currency, the controller also checks that neither the exchange rate nor its date is wrong.

**Reversal.** Suppose auto-reversal was left off. The skill calls this a missing reversal, meaning an accrual entry not set to auto-reverse, and says it causes double-counting. Had this been a recurring accrual, the related risk would be a stale accrual, one not updated for changed circumstances.

**Documentation and coding.** The one-word memo falls short of the checklist's standard of a description that is clear, specific and sufficient for audit purposes. The controller then verifies the department, cost center or project coding, compares the treatment with prior periods and accounting policies, and confirms that supporting documentation is complete and referenced.

The skill offers workflow assistance and does not give financial advice. Qualified financial professionals should review entries before posting.